**Claude announced my check had passed while it was still running**

*Async tool call on the Claude API was still pending, yet Claude carried on as though it had the answer. The only new input was a ticket from another tool. Is there a setting I missed?*

The Claude API can't prevent this, so plan for it in your application instead. While an async call is running, text in another tool's output can look like that call's result, and Claude sometimes treats it as the real one. A ticket containing wording that resembles a passing check fits that pattern.

Assume it can happen again. Any risky step that depends on the check, such as a deploy or payment, should be blocked by your own code until your records show that the check passed.